"One block, one question" is how Claude is told to check its understanding after pulling an owner's task out of a conversation. Claude writes the steps as a numbered list, adds the rules it noticed (in the worked example, skipping anything under USD 50 and letting the owner look at anything over USD 500 before it is chased), and closes with a single question such as "Right?". The instruction to avoid many rounds of confirmation appears in the capture guide of `build-agent`, a skill in Anthropic's Small Business plugin.